An administrator added one Anthropic certificate to Microsoft Defender for Endpoint and assumed everything from that company was now trusted. Some Windows devices still can't start chats, tasks, or Code sessions in Claude.

For Defender ASR, a Microsoft Defender for Endpoint certificate indicator matches a single certificate, not the publisher name. To allow the agent helper of Claude Desktop on third-party (3P), the signed binary that runs chats, tasks, and Code sessions, she needs a separate indicator for each Anthropic certificate. Their SHA-1 thumbprints are:

* **Issued October 2026**: `60C2D9C51F09822FFF4F194DE9EEDB67451292D1`
* **Issued October 2025**: `0D7581D2C51C59DF686C3000C70BF543F9F6C6CB`

She will also need another indicator whenever Anthropic renews its signing certificate. Before adding any certificate, she should check its thumbprint against this list.